Success on the chats, files or projects endpoints of the Claude Compliance API says nothing about access to other areas. The same key can be refused by the organization-data endpoints with this 403 `permission_error`:

```text
Missing required scopes. Got: ['read:compliance_user_data'] Needed one of: ['read:compliance_org_data', 'read:org_audit']
```

It can also be refused by the Activity Feed, `GET /v1/compliance/activities`, which asks for `read:compliance_activities` or `read:org_audit`. Both refusals happen when the key's only scope is `read:compliance_user_data`.